**Sub-agents in openshell-policy**

Sub-agents are listed among the things that the openshell-policy reference in anthropics/claude-quickstarts does not cover. Within a Claude Managed Agents session, they share the session's NVIDIA OpenShell sandbox, its token and its policy. The design offers no separation between them, and its architecture document says to give different trust levels different sessions and different profiles, a profile being the policy setup for one kind of agent.